The customer wants an answer on why a seal leaked, and the supplier quality engineer has two explanations, a worn tool and a bad material lot. The evidence backs each about equally. He wonders whether the report should just pick one.

The `inspection-to-capa` skill in Anthropic's Claude for Manufacturing plugin tells Claude to present both when two candidate root causes are supported equally. It treats a stated tie as a real finding, one that names the test that would settle it.

This follows from step 5 of the chain, which proposes ranked candidate causal chains with supporting and contradicting evidence on each link, plus the cheapest test that would confirm or kill each one. The skill rules out a single confident verdict because "a confident wrong root cause closes the investigation and the fix fails."